**Why an item is readable, and who sent it**

Greg, an IT administrator, opens a fetched message and has two questions: why his organization can see it, and which person it came from.

Two fields of the Get Review Item response, from the Claude API's beta Compliance API, answer them. A sample response contains:

```json
"actor": {
  "email_address": "email_address",
  "type": "user_actor",
  "user_id": "user_id"
},
"read_reason": {
  "type": "safeguards_review"
}
```

A `read_reason` of `safeguards_review` means that Anthropic flagged the item for the organization to review. A `user_actor` attributes the message to a user, identified by `user_id` (`user_...`). Its `email_address` is set only for a current member of an organization that the API key can read, and is otherwise null. The actor can also be `api_actor`, `service_account_actor`, `federated_actor` or null. Both fields can gain new types, so Greg's tooling should accept unfamiliar ones.